A network engineer wants to watch how well her company's Zoom calls are performing. Her first draft asks Zoom's Reports API for fresh numbers again and again, and she worries about how many requests that consumes.

For Quality of Service data, the rate-limiting guide in the partner-built Zoom plugin, part of Anthropic's knowledge-work-plugins repository, recommends QSS instead of polling the Reports API. QSS is push-based: data is sent to the application, so the application does not have to keep asking for it. According to the guide, QSS streams telemetry via webhooks/WebSocket, pushes data 4-6 times per minute and drastically reduces API call volume.

In practice she would drop the polling loop against the Reports API and have her tool receive the QSS stream over webhooks or WebSocket.